A fall from 99 overtime hours to 11 per two-week period, counted across drivers and warehouse associates, is one of the headline figures in Anthropic's case study of a Texas food bank. After Claude analyzed routing and shift patterns, the organization staggered start times so overtime stopped landing on the same few drivers. President and CEO Scott Burns of Montgomery County Food Bank attributes the reduction largely to that Claude-supported shift analysis. Among the results to date, Anthropic's account treats fleet and operations costs as the clearest measure.